**Reading an error's type and structured stop information in Java**

To get the error type from a service exception, Java code calls a method that arrived on 2026-03-31: `errorType()` on `AnthropicServiceException`, part of Anthropic Java SDK 2.19.0. Structured stop information on message responses came one day later, on 2026-04-01, when release 2.20.0 introduced `stop_details`. In the beta types that field became a union in 3.27.0 (2026-12-22), so its type has to be checked before a refusal's fields are read.